**Unrelated research tasks that should each start fresh**

Suppose several research questions have nothing to do with one another and are to be processed in parallel, or a task must begin with clean context on every run. Carrying conversation state between them serves no purpose. For such work, and for any self-standing research question, the Claude Agent SDK for Python offers stateless queries through `query()`, whose sessions are independent of each other.